A trade journalist writing about security vendors wants to know why one of them reaches its language model through Amazon's cloud service. For Semgrep, Anthropic's case study gives the reason: the company frequently works with customers in industries with strict data governance requirements. Amazon Bedrock provides a secure way to access foundation models like Claude within private environments, such as an organization's Amazon Virtual Private Cloud (VPC). Semgrep co-founder Drew Dennison said, "Security and privacy are non-negotiable for us and our customers." He continued, "The ability to access Claude through Amazon Bedrock—within a secure, compliant setup—gives us the flexibility we need without compromising on performance." The case study adds that this availability helps Claude fit into real-world enterprise environments.